The legal-clinic cold-start-interview skill in Anthropic's claude-for-legal repository includes a migration step for the clinic context file. It applies when a populated CLAUDE.md, meaning one with no `[PLACEHOLDER]` markers, exists at the cache path but not at the config path. The skill then tells Claude to copy the file to the config path and show the user what was migrated. The cache path comes first below, the config path second:

```
~/.claude/plugins/cache/claude-for-legal/legal-clinic/*/CLAUDE.md
~/.claude/plugins/config/claude-for-legal/legal-clinic/CLAUDE.md
```